A freelance consultant wants a checklist to review a client's coding agent deployment before handing it over. The client adapted Anthropic's riv2025-long-horizon-coding-agent-demo repository, an archived AWS re:Invent 2025 demo that describes itself as a starting point and not a production-ready template. Its infrastructure README for the AWS CDK stack lists seven best practices she can check:

1. Use context variables (passed with `-c`) for configuration, not hardcoded values.
2. Tag all resources with Project/Environment.
3. Enable removal protection (the RETAIN policy) for production EFS file storage and the ECR image repository.
4. Use Secrets Manager and never hardcode API keys.
5. Enable Container Insights for detailed metrics.
6. Set up alarms to monitor resource utilization.
7. Pin the CDK version in `package.json`.